**Stream Events (Claude API, Managed Agents, beta)**

Stream Events is the beta Claude API endpoint that delivers the events of a Managed Agents session as server-sent events. It is a GET request whose one path parameter, `session_id`, is a string that identifies the session to follow:

```
GET /v1/sessions/{session_id}/events/stream
```

Each item on the stream has the type `BetaManagedAgentsStreamSessionEvents`. That type is a union of event objects covering things such as user messages, agent responses, tool use and changes in session status.